# Design note: from supervised chat to tested delegation

The Claude Academy course AI Fluency for Scientists (beta) makes an observation about chat: the user directs each step, which means the AI saves time only for as long as the user is there. The section on working agentically responds by teaching learners to hand over a complete workflow. By its end, a learner has a tested skill that performs part of their work the way they would, and an agent that reports on their field each week.

Handing work over raises the question of trust, and checking appears in the course's stated outcomes. Learners are taught to delegate a whole workflow and test whether the result is trustworthy, and to request answers that show their code, assumptions and sources so that they can be verified. A further outcome concerns data: getting help with the analysis of sensitive data without sharing it.

The same habit of testing is applied to the models themselves. New models are released often, and the course's position is that their public scores reveal little about one scientist's tasks. Learners therefore create a repeatable measure of their own, which lets them tell within minutes whether a new model does their work better. They also settle in advance what action to take when that happens.

These ideas map onto the three things a learner builds:

| What is built | What it does |
|---|---|
| Workspace | Claude already knows the research, so it needs no re-explaining |
| Agent | Finds new papers in the field and reports weekly |
| Five-task benchmark | Shows whether a new model is better at the learner's work |